Under limited networking, a Claude Managed Agents cloud environment has separate switches for package managers and for MCP servers. Go code turns each on with `anthropic.Bool(true)`, in a struct of type `anthropic.BetaLimitedNetworkParams`:

```go
limited := &anthropic.BetaLimitedNetworkParams{
    AllowPackageManagers: anthropic.Bool(true),
    AllowMCPServers:      anthropic.Bool(true),
}
networking := anthropic.BetaCloudConfigParamsNetworkingUnion{OfLimited: limited}
```

As the last line shows, the Anthropic Go SDK selects limited networking when that struct is assigned to the union's `OfLimited` variant.